Once a file has been deleted, its name can no longer be looked up, and the Claude Compliance API activity feed (`GET /v1/compliance/activities`) does not supply it in the deletion record: the deprecated `filename` field there has stopped being populated. The record does always include the file's tagged ID, a value like "claude_file_01HX..." in `claude_file_id`. Deletion records of this kind have the activity type `claude_file_deleted`.